# Decision guide: moving a Claude Managed Agents workload from Claude Haiku 4.5 to Claude Haiku 5.5

Anthropic ran both models on an internal set of 79 scripted agent tasks, each attempted five times per run as a Claude Managed Agents session. Three results bear on an upgrade decision.

**Will quality improve?** An attempt passed only when the grader, Claude Sonnet 4.6, marked every checklist line as met. Claude Haiku 5.5 at effort `medium` passed between 91% and 93% of attempts across three runs. Claude Haiku 4.5 passed 63% in a single run.

**Is that a like-for-like comparison?** No. The numbers describe each model as served, not at matched settings. Neither model received a thinking setting, so Managed Agents used its own settings for each one. Thinking appeared in 59% of Claude Haiku 5.5's requests and in 22% of Claude Haiku 4.5's.

**How far will the bill drop?** It dropped by less than the price list suggests. Token prices are up to 90% lower on Claude Haiku 5.5, yet the token cost of the 79 tasks came down about 75%. The gap comes from very long prompts. Requests with prompts above 100,000 tokens pay higher long-context prices, and although they were only about 5% of Claude Haiku 5.5's requests, they accounted for 73% of its cost. These costs are token costs at list prices and leave out session runtime.

Before forecasting savings for your own agent, count how many of its requests exceed 100,000 prompt tokens, then run both models on your own tasks.